# Reference table: Claude Academy's AI Fluency courses by audience

Claude Academy tailors its AI Fluency series to different audiences. "4D" below refers to the framework of Delegation, Description, Discernment and Diligence.

| Course | Lessons | Quiz | Length | Focus |
|---|---|---|---|---|
| AI Fluency for builders | 9 | 1 | 3 hours | Owning the full arc from problem to shipped solution |
| AI Fluency for creative work | 8 | 1 | 5 hours | Intentional, analysis-driven decisions about AI in creative practice |
| AI Fluency for Scientists (beta) | 40 | none listed | 3 hours | Approaching work in an AI-fluent way |
| AI Fluency for nonprofits | 9 | 1 | 4 hours | Research, writing, data analysis, organization-wide adoption |
| AI Fluency for small businesses | 8 | 1 | 3.5 hours | 4D for research, customer data, operations |
| AI Fluency for educators | 4 | 1 | 1.5 hours | 4D for course design, learning materials, teaching practice |
| AI Fluency for students | 5 | 1 | 3 hours | 4D for learning, career planning, academic success |
| AI Fluency for pK–12 educators | 10 | 1 | 3 hours | Practical AI fluency that supports student learning |
| AI Fluency for pK-12 Train the Trainer | 4 | none listed | 45 minutes | A ready-to-run workshop kit |

Three titles for teachers are easy to confuse. The educators course is written for faculty, instructional designers and education leaders. The pK–12 educators course, made in partnership with Teach For America, develops a teacher's own fluency. Train the Trainer prepares a pK–12 educator to lead training for colleagues.

Lesson count does not predict length: the beta course for scientists fits 40 lessons into 3 hours, while the creative work course spends 5 hours on 8.